**Q: Why would a developer want both the Claude chat app and Claude Code? What does using them together look like?**

Anthropic gave two example workflows when it announced premium seats for the Claude Team and Enterprise plans on August 20, 2025. Premium seats include both Claude and Claude Code, the coding agent. In the first example, a developer researches an unfamiliar framework through interactive chats with Claude, then implements production-ready code using Claude Code in the terminal. In the second, the developer explores architectural approaches and evaluates trade-offs in Claude conversations, then switches to Claude Code to build the chosen architecture. Both examples put the exploration in the chat and the implementation in Claude Code.